**Finishing MCP OAuth by hand, and opting out of claude.ai MCP servers, in Claude Code**

An MCP OAuth sign-in in Claude Code normally completes through an automatic redirect to localhost. For cases where that redirect fails, Claude Code 2.1.63 (February 28, 2026) added a manual route: pasting the callback URL finishes the authentication. Users who did not want claude.ai MCP servers made available in Claude Code got an opt-out in the same version, in the form of the environment variable setting `ENABLE_CLAUDEAI_MCP_SERVERS=false`.